Last quarter someone on a law-firm research tool's team added prompt caching to its Claude API calls and ticked the item off. Responses still start slowly, and the current developer wants to know what else is left to try.

Before moving on, she should verify that the existing optimization works. Code that sets up caching is not proof of caching: the code or logs need to show cache reads above zero. It matters for this symptom because time to first token, the delay before a response starts, includes the time to read whatever part of the prompt isn't cached.

The same rule covers any optimization already in place. Asked "we already stream and cache, what's left?", `/claude-api latency-optimize` skips the lesson on caching, checks from the code or logs that it functions, and then lists the other changes that fit, with any paid lever last and marked as costing more.